The three-way decomposition in the variance-analysis skill of Anthropic's finance plugin extends price/volume analysis by giving mix its own term. It produces a volume effect, a price effect and a mix effect, each calculated separately. The volume effect is weighted by budget price and budget mix, the price effect by budget volume and actual mix, and the mix effect by budget price and budget volume.

```
Volume Effect = (Actual Volume - Budget Volume) x Budget Price x Budget Mix
Price Effect  = (Actual Price - Budget Price) x Budget Volume x Actual Mix
Mix Effect    = Budget Price x Budget Volume x (Actual Mix - Budget Mix)
```